A strategy consultant is profiling a company for which no division-level revenue can be found, and she worries the page will show an empty grid. The S&P Global tear-sheet skill's IB/M&A reference, in the GitHub repository anthropics/financial-services, normally presents the Revenue & Segment Breakdown as a table with columns for segment, revenue ($M), % of total and year-over-year growth, ending in a total row. If segment data isn't available, it tells Claude to replace the table with 2-3 sentences describing the revenue mix qualitatively, such as: "Revenue is primarily derived from subscription licenses (~70%) and professional services (~30%)." The skill's reasoning is that a blank table looks broken, while a qualitative description still conveys useful information.